The minimal smoke test is the validation step, Step 4, of the Team Chat get-started guide in the Zoom plugin from Anthropic's knowledge-work-plugins repository. It is a single small check that differs by integration type. A user-type integration (Team Chat API) sends one plain text channel message. A bot-type integration (Chatbot API) sends one plain text bot message. Advanced features, which the guide lists as buttons, forms and slash commands, come after the test.